**To save calls, I fetch the Google identity token once at startup and have my provider function hand that same string to the Anthropic SDK. Good idea?**

No. Google identity tokens expire after roughly 1 hour, so a string saved at startup goes stale in a long-running process. With Workload Identity Federation, the Anthropic SDK calls your token provider again and repeats the exchange automatically before expiry, and that provider should return a fresh identity token from the metadata server. In Python, do the fetch inside the function you pass as `identity_token_provider`:

```python
import google.auth.transport.requests
import google.oauth2.id_token

AUDIENCE = "https://api.anthropic.com"


def fetch_google_identity_token() -> str:
    request = google.auth.transport.requests.Request()
    return google.oauth2.id_token.fetch_id_token(request, AUDIENCE)
```

Pass the function itself to the SDK, not the result of calling it.